**Internal help-desk thread: "My workspace ID check comes back empty"**

**Tomás:** I want to know whether my service's key lands in our default workspace. I called a Claude Admin API endpoint and looked for `anthropic-workspace-id` in the response headers, but it wasn't there.

**Platform team:** That is expected. The header reports the workspace a credential resolved to, and Admin API requests don't resolve to one. It is also left off when a request fails before authentication completes, so a 401 error won't have it either. Do the check in two steps with two credentials.

Step one uses the service's own key. Set `ANTHROPIC_API_KEY` to that key, which should be scoped to a single workspace and must not be an Admin API key. Then send a Messages API request with the Anthropic Python SDK:

```python
import anthropic

client = anthropic.Anthropic()

response = client.messages.with_raw_response.create(
    model="claude-opus-5-6",
    max_tokens=1024,
    messages=[{"role": "user", "content": "Hello, Claude"}],
)
workspace_id = response.headers.get("anthropic-workspace-id")
print(workspace_id)
```

**Tomás:** It printed `wrkspc_01JwQvzr7rXLA5AGx3HKfFUJ`. Nothing in that says "default".

**Platform team:** The default workspace has an ordinary `wrkspc_` ID, which is why step two goes to the Admin API. Send the ID to Get Workspace, authenticated with an Admin API key. The default workspace returns `"name": "Default"`.

**Tomás:** Can I cross-check against the key record?

**Platform team:** Yes. In the Admin API, a Developer API key's `scope` field holds the ID of the workspace the key is scoped to, and that is true for the default workspace too. Compare it with the value you printed.